**Link a customer again: three steps when a refresh token exists**

Linking a customer again in Linked billing, a beta feature of Claude Platform OAuth, follows this order when the connection has a refresh token:

1. Unlink the customer if their user profile shows **Linked**.
2. Send them to approve with the existing user profile and an unchanged scope, one that includes `offline_access`.
3. Save the new `connection_id` and OAuth tokens over the old values.

Afterward, the Claude Console shows the profile as **Linked** once more.